`message.text()` returns the text of Claude's reply in Anthropic's beta Rust SDK for the Claude API. The `message` comes from awaiting `client.messages().create(&params)`. The params are built by `MessageCreateParams::new`, whose arguments are the model, the messages and `max_tokens`.

```rust
use anthropic::Client;
use anthropic::types::messages::{MessageCreateParams, MessageParam};

#[tokio::main]
async fn main() -> anthropic::Result<()> {
    let client = Client::from_env()?;
    let params = MessageCreateParams::new(
        "claude-opus-5-6",
        [MessageParam::user("What is the capital of France?")],
        16000,
    );
    let message = client.messages().create(&params).await?;
    println!("{}", message.text());
    Ok(())
}
```